A paging helper written for Claude Managed Agents (beta) lists, one that sends `page` and reads `next_page`, does not carry over to every list in the Claude API. Message Batches, Models and several Admin API endpoints paginate differently. Their responses contain `has_more`, `first_id` and `last_id`, and their requests identify the position in the list with `after_id` or `before_id`.